Two things are easy to miss when a Claude Enterprise MCP tunnel stack on Docker Compose is stopped for removal. One is a daily renewal of the install, which has to be removed from the host's schedule. The other is additional projects from the same directory, which `docker compose ls -a` reveals. Each of those needs the stop command with its project name in both places:

```bash
docker compose -p <name> stop tunnel-client && docker compose -p <name> down
```

The basic form is `docker compose stop tunnel-client && docker compose down`.